Sometimes a fast model is the right choice for carrying out a task but would benefit from a stronger model's input along the way. Claude Platform covers this case by letting the faster model, called the executor, ask a more capable model mid-generation for a plan or for a correction to its course. This feature is named the advisor tool, and the model being consulted is the advisor.